Kwame is writing one helper function to start all three support channels in a bike-rental app: messaging, video and booked callbacks. He wonders whether every channel has a sign-in step or only some of them.

In the Zoom plugin's Contact Center iOS patterns, just one does. The chat pattern calls `login()` immediately after `chat.initialize(with: item)`, and both calls sit inside the `status == .initial` check. The video and scheduled callback patterns initialize their services and never call `login()`.

```swift
if chat.status == .initial {
    chat.initialize(with: item)
    chat.login()
}
```

```swift
if video.status == .initial {
    video.initialize(with: item)
}
```

Here `chat` and `video` are the services returned by `chatService()` and `videoService()` on `ZoomCCInterface.sharedInstance()`, and `item` is the channel's `ZoomCCItem`. A helper that follows these Zoom Contact Center patterns therefore needs a chat-only branch for `login()`.